**Pointing Claude at one exact Synapse item**

*I already know which Synapse file I care about. Do I have to describe it and hope that Claude's search lands on it?*

No description is needed. With the Synapse.org connector in Claude, you can put the item's syn identifier straight into your prompt. This works for files, datasets and projects:

- File: "What's the processing history for file syn51543273?"
- Dataset: "Show me the custom metadata fields for dataset syn66364675"
- Project: "Give me a quick overview of the data assets in the SEA-AD challenge project with agentic track (syn66496696)?"

Knowing an identifier does not grant access. Each project's access controls still apply, and some data require approval from Synapse's governance team.